The Streaming Skills Plugin, found in the Claude plugin marketplace on claude.com, names five Confluent skills in its listing. They are `confluent-cloud-cdc-tableflow`, `confluent-cloud-flink-sql`, `confluent-cloud-provider-integration`, `confluent-skill-creator` and `confluent-skill-reviewer`. The first three deal with work on Confluent Cloud, while the last two deal with creating and reviewing Confluent skills.